The math-olympiad skill in Anthropic's claude-plugins-official repository lists six features that, by its own account, separate it from generic verify-and-refine. They are dual context isolation (verifiers see neither the solver's thinking nor other verdicts), pattern-specific attacks (checks for particular mistakes), an asymmetric vote with a pigeonhole exit (4 to confirm, 2 to refute, stopping once decided), a specification-gaming check first (confirming the intended interpretation), calibrated abstention (saying "no confident solution"), and a presentation pass that is separate from establishing correctness.